A construction punch-list company runs three connectors and needs the order of steps for sending them along with its OAuth app's review. Signing in with Claude is in beta. Its sign-up from your connector feature gives people who add a connector a **Continue with Claude** dialog box.

First, the team tests each connector on its test page on claude.ai. It then starts to publish the app for review in the Claude Console. Before submitting, it uses **Include your connectors**, if the Console displays that option, to select up to 10 connectors whose servers use this app's client ID. The Console submits them right after the app.

As soon as the app's status is **Active**, the team shows the Claude sign-in button to everyone. Last, it checks the status of all three connectors, because Anthropic can approve the app without approving a connector.